An e-commerce support platform has three of its own buckets connected to Claude. One holds a workspace's Sealed Safety Data, one was recently dropped by its workspaces, and one receives only Transcripts and Safety Cases. The developer assumes that a single subscription to failure notices watches all three.

The `external_storage.failed` and `external_storage.recovered` events of organization webhooks (beta, Claude API) come from Anthropic's daily check of customer-owned storage, so their coverage follows that check. The check includes each bucket that a workspace uses for Sealed Safety Data. It also includes each bucket in the `draining` status, meaning workspaces have stopped using it. The second bucket is covered while it has that status.

The third bucket is different. These events shouldn't be relied on for a bucket that receives only Transcripts and Safety Cases.